Femi is a reliability engineer building a dashboard of failures in her platform's eligibility list downloads. She has panels for the 404 responses and wants to know whether the call has a named failure under any other status.

It has one. The Claude API's Download Eligibility List endpoint can return HTTP status 503 with the error code `authorization_check_unavailable`. Like the endpoint's other codes, this value appears at `error.details.error_code` in the response body, so Femi's dashboard can read that field and count these responses separately from the two 404 codes, `eligibility_list_file_retired` and `eligibility_list_not_found`. She should keep a category for the general HTTP errors too, which any method can return.

The call in question is `GET /v1/user_profiles/eligibility_lists/{eligibility_list_id}/content`, a beta endpoint that requires `anthropic-beta: platform-efs-attestation-2026-11-05` and is restricted to platforms that Anthropic has approved for this.